Elena's review materials live in four places: the career ladder in her downloads, the template in an email, old reviews on her desktop and the team list in her notes. She wants Claude Cowork to use all of them and to put the results somewhere predictable.

The answer is a working folder. She drags the career framework, review template, last cycle's reviews and team roster into one folder and points Cowork at it. For example, `Reviews / 2026-Q1` might hold:

```
eng-career-framework.pdf
review-template.md
team-roster.md
```

Cowork reads the framework from that folder and writes one draft per report back to the same place. Elena then creates a Cowork project from the folder, which keeps her framework and her writing voice attached.